# Worked example: where the seconds went in a payout report

The Claude Cookbook notebook "Latency Optimization on the Claude API", published November 2, 2026, timed one job two ways with Opus 5.5 at medium effort. The job was to report an insurer's total Texas payouts on 2022 losses and the claim type paid the most. The data came from a tool returning 20 rows per page. One run used direct tool calls. The other used programmatic tool calling, in which the model writes a script that makes the calls from a code execution container.

| Run | Fetching pages | Answering | Total | Output tokens | Correct |
|---|---|---|---|---|---|
| Direct calls | 17.3s | 29.6s | 46.8s | 5,262 | Yes |
| From a script | 26.8s | 9.2s | 36.0s | 816 | Yes |

The script lost the first phase by 9.5 seconds, since those requests included writing the script. It won the second phase by 20.4 seconds: code had already summed the payouts and printed the total, leaving the model only to report it. The net gain was 10.8 seconds.

The output token column accounts for the answering gap. Claude produces output tokens one at a time, so each token left unwritten, thinking included, shortens time to last token (TTLT), the time until the whole response has arrived.

The two runs also differed in prompt caching. The direct-call run sent `cache_control={"type": "ephemeral"}` with every request, as its conversation gained a page of rows each round. The scripted run sent no `cache_control`: the pages went to the script, the prompt stayed the same size, and nothing was there to cache.

Latency varies with service conditions, so a rerun may give different timings.